**Injected text is gone, but the thinking remains**

You discover injected text in a conversation with `claude-opus-5-5` and cut it out. The edit changes content before later thinking blocks, so the Claude API reports them as "bound to a different conversation". Fix this by removing the invalid thinking blocks yourself, and do likewise after scrubbing a secret or personal data, or whenever you have no means of sending the setting. The automatic option leaves the thinking in your stored history. That option is `"drop_block"`, the beta value of `thinking.block_binding.prefix_mismatch_behavior` sent with `thinking-binding-controls-2026-08-01`.